Which Haiku, Sonnet or Opus model ID can go in a Claude API request that needs live web content? Haiku has two: `claude-haiku-4-5-20251001` and `claude-haiku-5-5`. Sonnet has four: `claude-sonnet-4-6`, `claude-sonnet-5`, `claude-sonnet-5-5` and `claude-sonnet-5-6`. Opus has seven: `claude-opus-4-5-20251101`, `claude-opus-4-6`, `claude-opus-4-7`, `claude-opus-4-8`, `claude-opus-5`, `claude-opus-5-5` and `claude-opus-5-6`. All thirteen support the web search tool.